Last month Ingrid, a Claude Ship admin at a fintech startup, tuned review timing repository by repository, with one busy codebase on request-only reviews. Now she plans to change the setting for the whole GitHub organization and wonders whether her tuning survives. In Claude's Code Review it doesn't. Each time she sets **Review runs** on the organization's row in the **Repositories** table, under **Organization settings > Claude Ship** on claude.ai, every repository in that GitHub organization takes the option she selects, including those she had set individually. If she picks **After every push**, the repository on **Manual (@claude review)** moves to it too. One exception holds: repositories she turned off on their own rows stay off. Any other individual timing she wants to keep has to be set again afterward.